`getSessionMessages()` and `InMemorySessionStore` are examples of TypeScript Agent SDK exports that the `/core` entry excludes. `/core` (`@anthropic-ai/claude-agent-sdk/core`) is the entry for applications that bundle the SDK with their own dependencies. If you need the `getSessionMessages()` function, the `InMemorySessionStore` class or another excluded export, use the root entry instead, and don't load both entries in one process.

```typescript
import { getSessionMessages, InMemorySessionStore } from "@anthropic-ai/claude-agent-sdk";
```